**Q: Can the recap skill in Google Analytics Skills by PaidSync.ai do a quarterly summary with year-over-year numbers? I think it can, but I want to confirm.**

It can. The `ga4-results-recap` skill in this Claude marketplace plugin writes a plain Google Analytics 4 (GA4) results recap for a week, a month or a quarter. It reports sessions, users, engaged sessions, key events and revenue, and compares them with two baselines: the period before and last year. The figures are broken down by channel, campaign and landing page. A quarterly recap would therefore set the quarter's results against both the previous quarter and last year.